**Q: I'm building my own executor for Claude's browser tool and wrote a helper that formats a "Tab Context:" string onto each result. I also skip the state block when nothing changed, since repeats would bloat the context. Sound right?**

Drop the helper. With the browser use tool (`browser_toolset_20260801`), the `Tab Context` footer is the API's job. Your executor supplies the structured `browser_state` block, which inventories the open tabs, and the API turns it into the footer text Claude reads.

Skipping unchanged state is allowed on members other than tab management, but it saves nothing. The API deduplicates the footer: if the tab state matches what it already rendered, later results don't repeat it. You can fill in the block generously on successful results at no cost. Error results must still omit it.